**I always thought Claude's memory tool was text only, so my handler assumes every `view` is one full read of a text file. Safe assumption?**

It fails in two ways. The description of the memory tool (`memory_20250818`) that Claude is given says that `view` displays image files with the extensions `.jpg`, `.jpeg` and `.png`. Your handler should therefore be ready for `view` calls on image paths.

That same description says the text view is truncated for files longer than 16,000 characters. Plan for follow-up calls on long files that use `view_range`, the optional field selecting lines of a text file:

```json
{
  "command": "view",
  "path": "/memories/notes.txt",
  "view_range": [200, -1]
}
```

Here `-1` asks for everything from line 200 to the end.